Magnific is an AI creative platform based in Málaga, Spain, which relaunched from Freepik in April 2026. It began with standalone generative tools and grew into a platform that integrates image, video, audio and 3D models from many providers. Around those models it adds professional collaborative workflows, custom agents and a library of more than 250 million assets. According to Anthropic's customer case study, Magnific serves over a million paying subscribers.